**When user profile responses do not match the Python SDK's types**

A beta user profiles response in a format that the Anthropic Python SDK's types do not describe can come from the beta value the caller passes. From version 2.18.0, released on 2026-12-07, the resource sent no beta value by default. Supplying one of two earlier values still produced the older format, and those values were `user-profiles-2026-08-18` and `user-profiles-2026-09-04`.